The report template of the code-review skill, in the Engineering plugin of Anthropic's knowledge-work-plugins repository, closes with a Verdict heading. Three outcomes are available there: Approve, Request Changes or Needs Discussion. The verdict is the final part of the report and comes after Summary, Critical Issues, Suggestions and What Looks Good.

```markdown
### Verdict
[Approve / Request Changes / Needs Discussion]
```